The shared AWS profile holds third place when a Claude Platform on AWS client, such as Python's `AnthropicAWS`, resolves credentials for SigV4 signing. Explicit constructor arguments come first. The environment variables `AWS_ACCESS_KEY_ID`, `AWS_SECRET_ACCESS_KEY` and `AWS_SESSION_TOKEN` come second. Only one source ranks below the profile: an assumed role or instance metadata, which is the fourth and final step of the chain.